# Questions and answers: agents and cross-session messages in Claude Code 2.1.247 and 2.1.248

**Can Claude Code sessions on Bedrock message each other?**
Yes, when they are on the same machine. Version 2.1.248 added cross-session messaging, which uses `SendMessage` and `ListAgents`, on Bedrock, Vertex and Foundry, and also when telemetry is disabled.

**Where does the reply go when a subagent messages another session?**
It is delivered to the parent session's conversation, not to the subagent. Version 2.1.248 changed the subagent's `SendMessage` result to say so.

**Why does an incoming peer message show only one line?**
Version 2.1.247 made collapsed display the default for cross-session peer messages. The preview reads `Message from @<sender>: <first line>`, and Ctrl+O expands it to the full body.

**What happens if the default messaging directory can't be used?**
As of 2.1.248, messaging falls back to a private per-user `/tmp` directory. The notice and `/status` name the directory to fix.

**Can one agent have its own prompt cache lifetime?**
The frontmatter key `experimental.cacheTtl`, added in 2.1.248, sets a per-agent prompt cache TTL (time to live) of `"5m"` or `"1h"`. It applies when no subagent TTL setting is configured.

**Which keys does the agent view's dispatch input use?**
After the 2.1.248 change, ctrl+enter dispatches and attaches, while shift+enter inserts a newline as it does in the prompt.

**Is there a quick way into auto mode from a Bash permission prompt?**
Version 2.1.247 added a tip there with a one-keystroke option, "Yes, and switch to auto mode".